**Matching a tool's output to the Claude API call that requested it**

After your weather function returns "15 degrees", that value has to be linked to the call that asked for it. The link is the identifier on the `tool_use` block in Claude's response, for example `toolu_01A09q90qw90lq917835lq9`. Copy that `id` into `tool_use_id` and send the output under the `user` role. The Python dictionary below is the message, and the block inside has the type `tool_result`.

```python
result_message = {
    "role": "user",
    "content": [
        {
            "type": "tool_result",
            "tool_use_id": "toolu_01A09q90qw90lq917835lq9",
            "content": "15 degrees",
        }
    ],
}
```